**One of my clients insists on terms that differ from our house standard. If I record that in a matter in the commercial-legal plugin, does it change the playbook for every other client too?**

It does not. The `matter.md` template in the matter-workspace skill of the commercial-legal plugin (anthropics/claude-for-legal) has a section called "Matter-specific overrides", defined as "Any deviation from the practice-level playbook that applies to this matter and only this matter." The template gives three illustrative examples, covering the LoL cap, tone toward the counterparty and governing law:

- "LoL cap: client requires 24 months, not house standard 12."
- "Tone: relationship-preserving — counterparty is a strategic partner."
- "Governing law: must be English law, not Delaware."

These are sample entries that show the form an override takes.